**Preparing a solar-quote tool for a newer model**

Next quarter, a solar installer's quoting tool moves to a Claude 4.7 model. Its Python requests to the Messages API still include a hand-picked reasoning allowance, and the developer wants the edits ready before the switch.

The current line is extended thinking, which is deprecated and which Claude 4.7 and later models reject with a 400 error:

```python
thinking={"type": "enabled", "budget_tokens": 12000}
```

Moving to adaptive thinking takes three edits. Delete `budget_tokens`. Replace the type `"enabled"` with `"adaptive"`. Pick an effort level, which becomes the control over reasoning depth and cost. The `thinking` parameter then reads:

```python
thinking={"type": "adaptive"}
```

Some behavior changes with the move, so the developer should rerun sample quotes and not assume identical results. Anthropic's Extended thinking migration guide lists the steps and the differences.